For a remote panel event on Zoom, a broadcast technician wants the camera feed of one chosen speaker. His app has switched to the one-person mode, yet no frames arrive.

In Zoom RTMS that mode is `VIDEO_SINGLE_INDIVIDUAL_STREAM`, and choosing it is not enough. The troubleshooting guide in the partner-built Zoom Plugin for Claude (anthropics/knowledge-work-plugins on GitHub) lists individual video mode without a participant subscription as a cause of missing video. The app must also do two things:

- Subscribe to `PARTICIPANT_VIDEO_ON` / `PARTICIPANT_VIDEO_OFF`. These events only tell the app whose camera is currently available.
- Send `VIDEO_SUBSCRIPTION_REQ` with a live `user_id`.

A new request replaces the previous participant stream. When the technician sends a request for a second panelist, the first panelist's video is replaced, since only one participant stream is supported at a time.